**Symptoms of sending Claude too many tools**

A context window filled with tool definitions, slower responses, higher costs and more difficulty for Claude in picking the right tool can all come from one design choice: supplying the whole tool library upfront. About 100 tools is the point past which this design stops being practical. That threshold comes from "Tool search with embeddings", a Python recipe in the Claude Cookbook that runs on `claude-sonnet-5-5` and offers semantic tool search as the alternative.